**Keeping a multi-phase setup from running on momentum**

To stop one setup phase from sliding into the next unapproved, each phase ends in a hard stop that waits for a person's sign-off. Each also begins the same way, with four lines telling that person what happens, how long, what changes, and what the closing gate will ask. Between the briefing and the stop lies the actual work. That briefing, work and stop pattern repeats in every setup phase of the On-Call Kit, Anthropic's kit for on-call work with Claude (GitHub: anthropics/oncall-kit).